**Annotated listing: one long Claude answer from the Anthropic Python SDK**

```python
client = anthropic.Anthropic()

with client.messages.stream(
    max_tokens=128000,
    messages=[{"role": "user", "content": "Write a detailed analysis..."}],
    model="claude-sonnet-5",
) as stream:
    message = stream.get_final_message()

print(next(block.text for block in message.content if block.type == "text"))
```

**`client.messages.stream(...)`** sends the request through the streaming Messages API. Streaming matters with `max_tokens=128000`, because a large limit on a non-streaming call risks a network failure. Some networks close connections that stay idle, and the period before they do so varies. The request can then fail or time out with no response from Anthropic. The SDK sets a TCP keep-alive socket option on its own, which can soften the effect on some networks. Developers who build a direct API integration can set the same option themselves.

**`stream.get_final_message()`** has the SDK read every event and hand back a complete `Message` object. That object is identical to the one a non-streaming call returns, so no event handling code is needed. The non-streaming route also faces a check: the SDK validates that such a Messages API request is not expected to exceed a 10-minute timeout.

**`next(...)`** picks the first content block whose `type` is `"text"`, and `print` shows its text.

**What the listing leaves out** is the server's own time limit. If a request can reach that limit, consider enabling Resumable Messages, a beta feature. With it enabled, a request that hits the limit finishes with a 200 response and `stop_reason: "server_timeout"` instead of a `timeout_error`. Exceptions to that behavior exist, so code should still be ready for errors.